"CLI for the control plane, SDK for the data plane" is the recommended division of work in Claude Managed Agents. The control plane covers agents and environments, which are relatively static resources managed with the `ant` CLI. The data plane covers sessions, which are dynamic and which the application drives through the SDK.